**Lowest model version number that works with async tools in Claude Managed Agents?**

It's 4.8. Claude Opus 4.8 is the only 4.x model listed for this beta feature, which lets an agent keep working and respond to messages while its tool calls run. You'll find it on all three platforms: the Claude API, Claude Models on Google Cloud (Anthropic managed), and Claude Platform on AWS.

Each of the remaining listed models has a version number of 5 or higher. Claude Fable, Claude Mythos, and Claude Sonnet start at 5, and Claude Haiku 5.5 is the only Haiku entry. The Mythos models aren't listed on Claude Platform on AWS. An agent on any 4.x model other than Claude Opus 4.8 has to move to a listed model before using async tools.